**How do I tell the Claude Platform on AWS client whether to send a bearer token or sign the request?**

You choose through the credential that the client ends up using. Each credential source maps to one authentication method:

| Credential source (Python names) | Result |
| --- | --- |
| `api_key` argument | `Authorization: Bearer` header |
| `aws_access_key` + `aws_secret_key` | AWS SigV4 signing |
| `aws_profile` | AWS SigV4 signing with the named profile |
| `ANTHROPIC_AWS_API_KEY` environment variable | `Authorization: Bearer` header |
| Default AWS credential provider chain | AWS SigV4 signing |

The rows are also in precedence order, top first. API keys produce a bearer header, and AWS credentials produce Signature Version 4 signing. If you expect SigV4 through the default chain, make sure `ANTHROPIC_AWS_API_KEY` isn't set, because it comes earlier.